# Which credentials does a List Review Notices request use?

List Review Notices (`GET /v1/compliance/review/notices`) is the beta Claude API endpoint that lists Anthropic's compliance review notices to organizations. It can be requested on the direct Anthropic host, on Claude Platform on AWS, and on Google Cloud (Anthropic managed). The platform you reach Claude through determines how the request authenticates.

**If you call `https://api.anthropic.com`,** send an API key as `Authorization: Bearer $ANTHROPIC_API_KEY`. An Admin API key with the `read:compliance_review_cases` scope can call this endpoint.

**If you use Claude Platform on AWS,** the request has no bearer header. It is signed with AWS SigV4, which curl performs when given `--aws-sigv4 "aws:amz:$AWS_REGION:aws-external-anthropic"` along with your AWS credentials. The request also carries `anthropic-workspace-id: $ANTHROPIC_AWS_WORKSPACE_ID` to identify the workspace.

**If you use Google Cloud (Anthropic managed),** the `Authorization: Bearer` header returns, but its value is an access token printed by gcloud in place of an Anthropic API key:

```bash
curl https://claude.googleapis.com/v1/projects/$ANTHROPIC_GOOGLE_CLOUD_PROJECT/locations/global/claudeOrganization/invoke/v1/compliance/review/notices \
    -H 'anthropic-version: 2026-10-21' \
    -H "Authorization: Bearer $(gcloud auth application-default print-access-token)"
```

The two cloud patterns also differ in how they say where the request belongs. AWS names a workspace in a header, while the Google Cloud command sends no workspace header and names the project in the URL through `ANTHROPIC_GOOGLE_CLOUD_PROJECT`.